`groups` is an object in `access.json`, the config file of the iMessage plugin for Claude Code, that lists the group chats in which the assistant participates. Each key is a chat GUID, an identifier of the form `iMessage;+;chat…`, and each value holds two settings, `requireMention` and `allowFrom`. An empty `groups` object makes the assistant DM-only, so it handles direct messages and no group chats.

```jsonc
"groups": {
  "iMessage;+;chat123456789012345678": {
    "requireMention": true,
    "allowFrom": []
  }
},
```